A 3-hour wait follows archiving whenever a bucket was attached to the linked workspace of an Enterprise Frontier Safeguards (EFS) customer on Claude Platform. Separately, a single linked workspace left unarchived is enough to block the operation. A platform has to archive all linked workspaces and let any such wait run out, or the API will refuse the request to delete the customer's user profile.